The API keys page in the Claude Console (`platform.claude.com/keys/api-keys`) asks for an expiration each time you create a Developer API key, the secret used to call Claude. Your options are:

- a preset of 3 hours, 1 day, 7 days, or 30 days
- a custom date and time
- **Never**

If the organization has a maximum expiration policy, presets and custom dates are limited to that maximum and **Never** is absent. Whatever you select stays fixed for the life of the key.